**`RESEARCH_SYSTEM_PROMPT` in the Claude Cookbook research agent**

`RESEARCH_SYSTEM_PROMPT` is the system prompt that the Claude Cookbook gives its research agent, built with the Claude Agent SDK for Python. It sets citation requirements so that research outputs can be verified:

```python
RESEARCH_SYSTEM_PROMPT = """You are a research agent specialized in AI.
When providing research findings:
- Always include source URLs as citations
- Format citations as markdown links: [Source Title](URL)
- Group sources in a "Sources:" section at the end of your response"""
```

The string reaches the agent through the `system_prompt` option, written as `ClaudeAgentOptions(system_prompt=RESEARCH_SYSTEM_PROMPT)` alongside the agent's other options.